**I published an artifact from a Claude chat. Do my friends have to sign up to use it, and does their usage eat my limits? Also, I'm upgrading to Team soon.**

Anyone with the link can view and use a published chat artifact (a legacy artifact shared with "Publish") without a Claude account. They're asked to sign up only for features that use Claude.

Friends signed in on Free, Pro, Max, or Ultra plans can also copy and save it, and features that use Claude count toward their own usage limits.

Your upgrade won't break the link. The public link of an artifact published before upgrading to Team keeps working afterward.